**Q: I assumed the Payroll sheet in the month-end close packet breaks out what each employee was paid. Doesn't my accountant need that?**

A: It doesn't break that out. The close packet format for the month-end-prep skill in Anthropic's small-business plugin keeps the Payroll sheet to totals only, with no employee names and no per-person amounts. The reason given in the skill's Close Packet Format Reference is that the run count and the month totals are what an accountant needs. Contractor payments likewise appear as one row. When Gusto supplied that contractor row, the sheet carries the footnote "Contractor payments cover US contractors only." The Payroll sheet is present only when a payroll connector is connected.